"Nothing is applied, sent, or written to your systems without your say-so" is the promise that one Anthropic plugin's README makes to plant users. It rests on a pause: any skill about to change something stops for approval before it acts. Requests are made by describing the need, which the right skill then takes up, so there is nothing to memorize. The plugin that works this way is Claude for Manufacturing.